**Worked Example: A Session with Paycor WISE Assistant in Claude**

This example follows an HR administrator through the kinds of work that the Paycor WISE Assistant plugin supports in Claude. The plugin connects Claude to Paycor's workforce intelligence experience.

1. **Asking about the workforce.** The administrator types a question about the workforce in ordinary language. The plugin accepts natural-language questions of this kind, along with questions about HR functions.

2. **Summarizing what comes back.** Next the administrator wants the overall picture. According to the plugin's listing, users can retrieve authorized information and then summarize workforce trends or reporting insights.

3. **Getting a report explained.** One Paycor report needs interpretation, so the administrator asks Claude about it. Claude can summarize and explain available Paycor information, and reports and process guidance are both examples of such information.

4. **Checking a process.** The administrator then asks how to carry out an administrative task. Guidance is offered for supported administrative tasks.

5. **Drafting.** Finally, the administrator asks for help writing up the findings. Claude can help draft or transform HR-related content based on the information that is accessible.

At no step did the administrator leave Claude or move to another application. The listing presents this as a time saving: because workforce information and Paycor process guidance can be reached directly in Claude, the plugin reduces context switching, meaning the back-and-forth between separate applications.